Under 300 words is the ceiling for a leadership update in one part of Anthropic's stakeholder-update skill, the workflow step, while the skill's tips for executive updates set it at under 200 words. Either way, the update fills this template from the Product Management plugin:

```
Status: [Green / Yellow / Red]

TL;DR: [One sentence — the most important thing to know]

Progress:
- [Outcome achieved, tied to goal/OKR]
- [Milestone reached, with impact]
- [Key metric movement]

Risks:
- [Risk]: [Mitigation plan]. [Ask if needed].

Decisions needed:
- [Decision]: [Options with recommendation]. Need by [date].

Next milestones:
- [Milestone] — [Date]
```